**Q: My Deal Desk starter app is full of red error blocks. I assume my setup is broken?**

Not necessarily. In the Deal Desk starter from Anthropic's Claude Managed Agents workshop, every unfinished route handler parses the request and then ends with `return stub("TODO n", "...")`. That call returns a 501, and the UI shows it as a red block naming the TODO to fill in. A comment above the stub sketches the SDK call. Put your code between that comment and the stub line, so your `return` makes the stub unreachable. The rails poll, so errors clear without a refresh.

The stream route, TODO 5, works differently. There `lib/sse.ts` gives you a `write(event)` callback, and you write the loop and delete the `throw`.